The prefix check is the Claude API's test, on models with preserved thinking, that the system prompt, tools and messages before a thinking block have not been changed. Summarizing or cutting older turns in your own application code breaks it for the turns you keep. The thinking in a kept turn originally followed certain messages, and once those messages are gone, that thinking fails the check. A request that fails it can get a 400 error.